A validation error on a class passed to the Claude Java SDK for structured outputs can mean that the class yields zero schema properties. Three things are worth checking: whether it declares any fields or getter methods, whether `@JsonIgnore` has hidden all of its `public` members, and whether its non-`public` members are all missing `@JsonProperty`. The underlying rule is one property or more per class. This class breaks it, because its only member is excluded:

```java
static class Book {
    @JsonIgnore
    public String genre;
}
```